A quality engineer at an online tutoring business knows the team's Claude agent has been revised several times. She needs to record exactly which revision the production setup is running.

In the Anthropic Terraform provider (`anthropics/anthropic`, public beta), the `anthropic_beta_deployment` data source reads a Claude Managed Agents deployment, a configured instance of an agent. Its read-only `agent` attribute is a reference to the agent that the deployment runs, resolved to a concrete version. The attribute contains two fields: `id`, a String, and `version`, a Number. Because the reference is resolved, `version` gives her a specific number to write into her test report.

```hcl
output "agent_id" {
  value = data.anthropic_beta_deployment.tutor.agent.id
}

output "agent_version" {
  value = data.anthropic_beta_deployment.tutor.agent.version
}
```